Claude Platform on AWS supports data residency, the geographic controls for inference and storage, at stable status. One of the feature's two settings is limited there: workspace geo, which determines where data is stored at rest and where endpoint processing occurs, is not configurable. Claude Managed Agents sessions on this platform run with a workspace geo of `"us"`.